**The bash tool definition in the orchestration mode example is a single line. Did someone forget to finish it, and who actually executes the commands?**

It's complete. In Anthropic's Python example for the Claude API, the whole declaration is:

```python
BASH_TOOL = {"type": "bash_20250124", "name": "bash"}
```

Because `bash_20250124` is an Anthropic-defined tool, it's declared by `type` and `name`, without the `description` and `input_schema` that the example's custom tools carry. Execution is your application's job and takes place locally. No sandbox is involved, so every command gets the permissions of the process that launched the example. Whatever that process can read, change or delete, a model-requested command can too.